Three things should not be gathered by hand from events when Python code streams through the Claude API SDK's `client.messages.stream()` helper: text, tool inputs and usage figures. An event loop is still useful for showing progress, but the complete values are built by the SDK itself. The place to read them is the message returned by `stream.get_final_message()`.

```python
with client.messages.stream(
    model="claude-opus-5-6",
    max_tokens=64000,
    messages=[{"role": "user", "content": "Draft a haiku"}]
) as stream:
    for text in stream.text_stream:
        print(text, end="", flush=True)  # display only
    response = stream.get_final_message()

print(response.content, response.usage.output_tokens)
```